A logistics company is moving its shipment-tracking agent onto its own machines. The developer has one secret in a configuration file and plans to copy it to the web app, the agent server, and every program that runs shell commands.

Self-hosted Claude Managed Agents, where you run both the agent service and its sandboxes on your infrastructure, uses three separate credentials. The server API key belongs to your applications, the `ant` CLI, and the admin CLI, and it authenticates requests to your server. The inference credential stays with the server and authenticates its model calls to your inference provider. The environment key goes to workers, the programs that poll the server and run the agent's shell and file tools. It authenticates one environment's work queue and that environment's sessions.

The logistics developer should therefore place each secret with its own holders.